**Cents, blanks, and a second model in a capacity request**

The developer of a museum audio-guide scripting tool is asking Anthropic for more throughput. Her forecast says $1,249.50 a month, she is unsure of peak traffic, and one of her two models handles far less than the other.

The **Request higher limits** form in the Claude Console, for Claude Models on Google Cloud (Anthropic managed), needs every field completed, but approximate numbers are acceptable. **Expected monthly spend** wants whole US dollars, so she enters 1250. Under **Peak tokens per minute** she gives her best estimates for **Input** and **Output**, leaving cache reads out of **Input**.

Those two numbers apply to each model picked in **Which models?**. The lighter model's figures go in **What are you building, and why do you need higher limits?**. The form is unavailable with HIPAA readiness, zero data retention (ZDR), or customer-managed encryption keys (CMEK) turned on.